A code reviewer on a translation agency's subtitle tool spots three different guesses at the same setting. One file says the identity token is meant for the tool itself, another uses a longer API address, and a third leaves a blank to fill in later.

For Workload Identity Federation (WIF) between SPIFFE and the Claude API, there is a single correct answer. The audience requested for a JWT-SVID, the signed token holding the workload's SPIFFE identity, is always:

```text
https://api.anthropic.com
```

It belongs in three places. If spiffe-helper fetches the token, set its `jwt_audience` to this value. If the code calls the SPIFFE Workload API, pass it in the `FetchJWTSVID` call. On Anthropic's side, put it in the federation rule's `audience` matcher. The caller chooses `aud` at fetch time, so the requested value is the one that ends up in the token.